"Are my pages cited in AI search?" Answering that means tracking whether a site is cited, or its brand named, by ChatGPT, Claude, Perplexity, Gemini and AI Overviews, and seeing who receives the citation instead. In the AEO Skills plugin that Atlan made for the Claude marketplace (AEO is answer engine optimization), this tracking is the job of the `ai-citation-tracker` skill.